A school-district developer has a script in which Claude Sonnet 4.6 enters attendance figures into a desktop records program. She wants to try Claude Haiku 4.5 and plans to change only the model name.

More has to change. The script uses the computer use tool, which lets Claude read screenshots and control the mouse and keyboard, and its required beta header depends on the model. A beta header unlocks a feature before it joins the standard API. Claude Sonnet 4.6 takes `computer-use-2025-11-24`, while Claude Haiku 4.5 requires `computer-use-2025-01-24`.

The tool version changes with it: `computer-use-2025-01-24` goes with `computer_20250124`, the version for Claude Haiku 4.5, where computer use has beta status. The header belongs on every request. In the Python SDK she passes it through `betas` and calls the beta namespace.